While an agent calls a tool or receives a result from an MCP server, a preview-enabled Claude Managed Agents (beta) stream sends no `event_delta` fragments for that activity. Nothing is misconfigured. Incremental delivery exists for the words the assistant writes, and tool use, tool results and MCP results fall outside it. An interface can therefore animate the agent's prose as it is generated but cannot do the same for tool activity. This is the text-only limitation of live previews.